An open-source maintainer named Lena wants feedback on a contributor's code without having it edited. She needs a Claude Code shortcut meant for looking and reporting.

The command-development skill in Anthropic's plugin-dev plugin calls this the read-only analysis pattern for slash commands. It has two parts. The `allowed-tools` field in the frontmatter, the settings block at the top of the command file, lists `Read` and `Grep`. The body then instructs Claude to analyze without modifying:

```markdown
---
allowed-tools: Read, Grep
---

Analyze but don't modify...
```

The skill gives code review, documentation and analysis as the uses for this pattern. Its `/security-review` example has the same `allowed-tools: Read, Grep` line. Lena copies the frontmatter into a Markdown file under `.claude/commands/` and replaces the ellipsis with the points she wants checked.